**Cloud secret managers and the self-hosted Agent Proxy**

AWS Secrets Manager and Google Cloud Secret Manager are the two secret managers that Claude Code's self-hosted Agent Proxy reads itself. For any other manager, copy each secret into a file with a root script. The proxy reuses each value from either cloud manager for 5 minutes. A rotated, revoked, or disabled value can therefore stay in use for up to 5 minutes, and a new Google Cloud version behind the `latest` alias takes effect within 5 minutes.